**How to install the Claude desktop app and reach Claude Code**

These steps take you from a machine with nothing installed to an open Code tab, the part of the Claude desktop app that holds Claude Code.

**1. Get the right build.**

- On a Mac there is one universal download that serves both Intel and Apple Silicon.
- On Windows, the standard download fits x64 processors, and it also fits ARM64 when the system is Windows 11. An ARM64 machine on Windows 10 needs the separate ARM64 installer.
- On Linux the app is in beta. It installs on Ubuntu and Debian through apt or a .deb package.

**2. Install it.** Run the downloaded installer on macOS or Windows, or complete the Linux install steps.

**3. Launch Claude.** Look in the Applications folder on macOS, the Start menu on Windows, or your application launcher on Linux.

**4. Sign in** with your Anthropic account.

**5. Click Code** at the top of the sidebar. When the tabs appear as icons without labels, hover over one and its name appears.

**6. Deal with anything that interrupts you.** Three things can appear after the click:

| What you see | What to do |
| --- | --- |
| A prompt to upgrade | Subscribe to a paid plan first |
| A prompt to sign in online | Finish that sign-in, then restart the app |
| A 403 error | Work through authentication troubleshooting |

Once the Code tab opens cleanly, you can choose a project folder and give Claude a task.